A legal operations team wants its contract reviewer to process big batches through a background program of parallel readers, without the reviewer handing out tasks one by one.

That calls for dynamic workflows in Claude Managed Agents (beta), where the agent writes a program that runs many agents and combines their results. Set `multiagent.type` to `"multiagent_20261001"` and enable `workflows`. Delegating to subagents, where the agent assigns tasks itself and reads each report, is also on by default with this type. For workflows only, disable `subagents`. With the Python SDK:

```python
agent = client.beta.agents.create(
    name="Contract Reviewer",
    model="claude-opus-5-6",
    system="You review contracts. For more than a few, start a workflow run.",
    tools=[{"type": "agent_toolset_20260401"}],
    multiagent={
        "type": "multiagent_20261001",
        "workflows": {"type": "enabled"},
        "subagents": {"type": "disabled"},
    },
)
```

Leaving out the `subagents` line keeps both mechanisms on. On Amazon Bedrock the block accepts only the `coordinator` type, so this configuration isn't available there.